# How to build a recent-sessions menu with the TypeScript Agent SDK

This guide prints a menu of a project's latest sessions using `listSessions()` from `@anthropic-ai/claude-agent-sdk`.

**Step 1: Request the sessions.** Pass the project directory and a limit. Results arrive sorted by `lastModified` in descending order, so the newest session is first and a limit of 10 yields the 10 most recent ones.

```typescript
import { listSessions } from "@anthropic-ai/claude-agent-sdk";

const sessions = await listSessions({ dir: "/path/to/project", limit: 10 });

for (const session of sessions) {
  console.log(`${session.summary} (${session.sessionId})`);
}
```

**Step 2: Choose a label.** Each item is an `SDKSessionInfo` object. Its `summary` string is always set and serves as the display title, drawn from a custom title, the most recent prompt, an auto-generated summary, or the first prompt. The UUID in `sessionId` and the `lastModified` time, in milliseconds since epoch, are always set too.

The separate `customTitle` field can be `undefined`. It carries the custom title when one exists, for example one set with `--name`, `/rename`, a hook's `sessionTitle` output, or `renameSession()`. Without a custom title, it falls back to the AI-generated session title if the session has one. A menu that must show text on every row should therefore use `summary`.

**Step 3: Decide about worktrees.** When `dir` sits inside a git repository, the list includes sessions from all worktree paths, because `includeWorktrees` defaults to `true`. Turn the option off if the menu shouldn't gather sessions from every worktree:

```typescript
const narrower = await listSessions({
  dir: "/path/to/project",
  limit: 10,
  includeWorktrees: false
});
```